A change review for a live Linked billing app (Claude Platform OAuth, beta) starts when you alter the app's name, logo, homepage, or redirect URIs. Until Anthropic approves the change, new connections are limited to test users, the people on the app's **Test users** list. A rejection keeps that limit in place. Editing the app's permissions or client authentication starts no review, and for an organization with invoiced billing no change starts one.